**What an agent can read in a Claude Managed Agents session**

Claude Managed Agents, a beta feature that uses the `managed-agents-2026-04-01` beta header, gives each session a sandbox where the agent works. On the Claude API, a developer supplies input by uploading a file through the Files API and mounting it, which means adding it to the session's `resources` array so that a copy appears in the sandbox.

The agent can work with any file type. The common categories below are examples, and a format missing from them can still be mounted:

- Source code: `.py`, `.js`, `.ts`, `.go`, `.rs` and other languages.
- Data files: `.csv`, `.json`, `.xml` and `.yaml`.
- Documents: `.txt` and `.md`.
- Archives: `.zip` and `.tar.gz`.
- Binary files.

The last two categories involve an extra step inside the sandbox. An archive holds other files, and the agent can unpack it using bash. A binary file is something the agent can process with tools appropriate to it.

Whatever its type, a mounted file arrives as a read-only copy. The agent can open and read a mounted Rust source file, a YAML file or a zip archive, but it cannot alter the original that was uploaded. File type and write access are therefore separate questions. The first has no allowlist, while the second has one answer for every mounted file.

Consider a session that receives a Markdown document, a JSON data file and a `.tar.gz` bundle of Go code. All three are valid inputs. The agent reads the first two, uses bash to extract the third, and leaves all three uploaded originals as they were.